**The `output` chain and the VM's own mounts and tunnels**

The `output` chain of the nftables runner egress rule for Claude Code's self-hosted Agent Proxy (public beta) ends in a `drop`. Loading the rule can break network mounts and tunnels that the runner's Linux VM uses itself, including SMB, VXLAN, and WireGuard. Before you load it, insert one accept line above that last `drop` for each mount or tunnel the VM needs. An SMB server and a tunnel peer would be allowed like this:

```text
ip daddr <smb-server-ip> tcp dport 445 accept
ip daddr <tunnel-peer-ip> udp dport <peer-port> accept
```